**New to all this. How does a company find out whether it can get the temporary no-retention option for Claude Fable? Do we wait, or can we ask?**

Either route exists. The option you mean is zero data retention (ZDR) with Claude Fable 5.2, Fable 5.1, and Fable 5. Anthropic or your cloud provider will reach out directly to organizations that are eligible. You can also ask to be considered by filling in the form at https://claude.com/form/enterprise-frontier-safeguards.

Submitting the form is a request for consideration, and the option goes to eligible customers only. It covers a customer's own internal business applications and runs for a limited time as a transition to Enterprise Frontier Safeguards (EFS), Anthropic's offering that combines automated safety monitoring with optional customer-controlled storage of retained monitoring data. Under the standard policies, these models retain prompts and completions for at least 30 days by default.